`sessions->create`, reached in the Anthropic PHP SDK as `$client->beta->sessions->create`, starts a Claude Managed Agents session for an agent that is already defined. An agent is the persistent object holding `model`, `system` and `tools`, and a session needs one to exist before it can start. The order in PHP is therefore fixed: `$client->beta->agents->create()` runs first, and the session call then references its result. Below, `$tools` is the agent's tool list and `$environment` was created earlier.

```php
$agent = $client->beta->agents->create(
    name: 'Release Notes Helper',
    model: 'claude-opus-5-6',
    system: 'You draft release notes from commit history.',
    tools: $tools,
);

$session = $client->beta->sessions->create(
    agent: $agent->id,
    environmentID: $environment->id,
    asyncTools: ['type' => 'enabled'],
    title: 'First run',
);
```